Order matters when getting programmatic access to your organization's Claude activity events: turn the API on for the organization first, then create a key. The key can be an Admin API key or a Compliance Access Key with scoped permissions. Both support retrieving, filtering, and paginating the shared Activity Feed when they carry `read:compliance_activities`. Claude Platform on AWS and Claude Models on Google Cloud (Anthropic managed) organizations use platform credentials rather than creating either key. This sequence is the setup for Anthropic's Compliance API.